Blue for inputs, black for formulas and green for links is one color convention, though a financial model may use its own as long as it applies it consistently. Alongside that, a reviewer confirms that inputs sit apart from calculations, that date headers match across all tabs, that units don't drift between thousands, millions and actuals, and that tabs run Assumptions → IS → BS → CF → Valuation. Together these form the model-scope structural review of the `audit-xls` skill in Anthropic's earnings-reviewer plugin (repository anthropics/financial-services).